# Worked example: reading an unmanaged agent's context trace

The Claude Cookbook notebook on context engineering (published March 20, 2026, written in Python) begins its experiments with a control. Its research agent runs with no context-management configuration, so neither compaction (summarizing earlier turns) nor tool-result clearing (dropping old tool output) is active. The notebook examines this one baseline run twice, once for what happens on a 1M-token context window and once for what would happen on a 200K window.

The run recorded the total input size at each turn, cached tokens included:

| Turn | Context tokens | What the agent did on that turn |
|---|---|---|
| 1 | 1,058 | four `read_file` calls |
| 2 | 166,043 | one `record_finding` call |
| 3 | 168,242 | four `read_file` calls |
| 4 | 332,821 | one `record_finding` call |
| 5 | 335,279 | final answer |

Each row's tool results show up in the next row's total. The first batch of four documents took the context from 1,058 to 166,043 tokens, and the second batch took it from 168,242 to 332,821. The two note-taking turns were small by comparison, adding 2,199 and 2,458 tokens. Nearly all of the growth came from large tool results; each document in the corpus is about 40K tokens with its appendix tables.

No row is lower than the one before it. With nothing configured to remove content, zero context events fired, and the final context was also the peak: 335,279 tokens.

In total the agent finished in 5 turns with 8 file reads and 2 notes. Under the first lens it completed normally, since 335,279 tokens fit within 1M. Under the second lens it would not have fit, because the turn 4 request was already far above 200K.